**How to ask Claude for Manufacturing for work, group by group**

In Anthropic's Claude for Manufacturing plugin, the user describes a need and the matching skill picks it up. The twelve skills fall into six groups, and five chains run skills in sequence.

1. **Core.** Say "set us up" for `onboarding` and "pull the data together" for `data-consolidate`. Say "we use SAP" or "can you reach our MES?" for `custom-connector`, which tries seven tiers from the top: vendor MCP, community MCP, scoped API wrapper, read-only database view, Zapier bridge, screen automation as a last resort, scheduled export. It settles on the highest that actually works.
2. **Sales.** "An RFQ came in" calls `customer-inquiry-intake`. The RFQ to quote chain continues through `data-consolidate` and a design step in Autodesk Fusion to `quote-build`, with four gates.
3. **Quality.** "We found bad parts" calls `ncr-writeup`, which leads to `root-cause-capa` in the Inspection to CAPA chain.
4. **Supply chain.** "We need an alternate supplier" calls `supplier-quote-request`, the final step of Supplier escape to alternate source, after `ncr-writeup` and `root-cause-capa`.
5. **Operations.** "The machine is down" calls `breakdown-diagnosis`, which feeds `daily-production-report` in Breakdown to next report. The scheduled Morning plant pulse reaches the same report from `data-consolidate`.
6. **Design.** "Generate variants" calls `design-space-explore`, and "which design should we pick?" calls `trade-study-report`.

With `trade-study-report` there is no need to request a sensitivity analysis, because one runs every time. It identifies the criterion the decision rests on, the point where the winner flips, and any option that never wins under a plausible weighting. The memo records what was ruled out and why, and lists the risks still open in the recommended option.